Classes other than `Anthropic::Client` in the Anthropic Ruby SDK do not have locks protecting their underlying data structure, unless otherwise specified. The client is the one described as threadsafe (and as fork-safe only with no HTTP requests in flight). That description of the client should not be read as covering the rest of the SDK's classes when writing multithreaded Ruby code for the Claude API.